An agent written in Java that wants memory, tool search and web search from the Claude API needs a single import prefix for all three tool classes. None of these features is beta, so the classes `WebSearchTool20260318`, `MemoryTool20250818` and `ToolSearchToolRegex20251119` all sit in the package used by `client.messages()`. The web search class named here is the dynamic filtering variant for Claude 4.6 and later models; `WebSearchTool20250305` serves older models, Vertex and Foundry deployments hosted on Azure. The shared package in the Anthropic Java SDK is `com.anthropic.models.messages`.

```java
import com.anthropic.models.messages.*;
```